# Three Output Formats of the vendor-agreement-review Skill Compared

The `vendor-agreement-review` skill belongs to the commercial-legal plugin in Anthropic's claude-for-legal GitHub repository. It has Claude read an inbound vendor contract against the playbook, meaning the contract positions a legal team has recorded, and it can deliver the result in three forms.

| Format | When it applies | Shape |
|---|---|---|
| Full memo | Default | The complete review memo |
| Slack-sized summary | Someone asks "is this okay?" in a channel | Two lines and a link |
| Redline doc | Only if the user asks for it | A .docx with tracked changes |

**Full memo.** As the default, the memo has an assigned home. It goes either in the contract lifecycle management (CLM) record or in the Drive folder given in the house-style section of `~/.claude/plugins/config/claude-for-legal/commercial-legal/CLAUDE.md`.

**Slack-sized summary.** The short form points to the full review instead of repeating it. Its template packs in the counterparty, the agreement type, a verdict, issue counts by severity color, the link and the approval needed:

```
[Counterparty] [type] — NEEDS WORK. 1🔴 (uncapped liability §8.2), 2🟠. Full review: [link]. Needs [GC] approval.
```

**Redline doc.** A redline is a marked-up copy of the contract showing proposed edits. On request, Claude is to build it with the docx skill as a .docx file with tracked changes. Each change carries a comment that cites the playbook position behind it.

Whatever the format, the plugin's README describes every output as a draft for attorney review and not a legal conclusion.